**Our staging tests hit both Claude Opus 5.6 and Claude Opus 5.5. I want any accidental history edit to be rejected the same way on each. Possible?**

Yes. Send the beta header `thinking-binding-controls-2026-08-01` and set `thinking.block_binding.prefix_mismatch_behavior` to `"error"` on every request. When a thinking block fails the prefix check, meaning `system`, `tools`, or an earlier message changed after Claude produced it, the Claude API rejects the request with a 400 error naming the first invalid block.

Leaving the setting out, or passing `null`, hands the decision to the model that receives the request. Claude Opus 5.6 then returns a 400 error, while Claude Opus 5.5 may return the 400 or may let the failing blocks through with no error. Thinking has to be on for requests that carry the setting.